The Text Completions API and the Messages API from Anthropic accept a system prompt for Claude in different places. With the Text Completions API, the system prompt is text placed inside the prompt itself, before the first `\n\nHuman:` turn. With the Messages API, it goes in a dedicated `system` parameter of the request. The evaluation answers in the Claude Cookbook guide "Retrieval augmented generation" (July 2, 2024) describe this distinction.